**Signed in with `ant` inside WSL, then launched my script from Windows outside WSL, and it doesn't pick up the login. What did I miss?**

The script needs to run where you signed in. When you sign in with `ant`, Anthropic's command-line tool for the Claude API, inside Windows Subsystem for Linux (WSL), run your code in WSL as well so that it finds the sign-in.

The whole Windows sequence stays in the WSL shell. Install with the curl command, check the installation, and sign in:

```bash
curl -fsSL https://platform.claude.com/install/ant.sh | sh
ant --version
ant auth login
```

Start your script from WSL after that. Microsoft's WSL installation instructions are at https://learn.microsoft.com/windows/wsl/install.